The `pptx` Skill, when added to a Claude Messages API request that earlier listed only `xlsx`, changes the prompt prefix, so the second call misses the prompt cache. Both are pre-built Anthropic Agent Skills that run through the code execution tool. In the Python SDK:

```python
client = anthropic.Anthropic()

response1 = client.messages.create(
    model="claude-opus-5-6",
    max_tokens=4096,
    container={
        "skills": [{"type": "anthropic", "skill_id": "xlsx", "version": "latest"}]
    },
    messages=[{"role": "user", "content": "Analyze sales data"}],
    tools=[{"type": "code_execution_20250825", "name": "code_execution"}],
)

response2 = client.messages.create(
    model="claude-opus-5-6",
    max_tokens=4096,
    container={
        "skills": [
            {"type": "anthropic", "skill_id": "xlsx", "version": "latest"},
            {"type": "anthropic", "skill_id": "pptx", "version": "latest"},
        ]
    },
    messages=[{"role": "user", "content": "Create a presentation"}],
    tools=[{"type": "code_execution_20250825", "name": "code_execution"}],
)
```

Had `response2` repeated the one-item list, it would have been a cache hit.